**Instructions that live in a subfolder**

A game studio keeps engine rules at the top of its repository and shader-specific notes in a `shaders/` subfolder. Tomás, a graphics programmer, starts Claude Code in the repository root and wonders whether both sets of notes get seen.

If the notes are CLAUDE.md files, the instruction files that Claude Code reads as persistent context, both can reach Claude, but at different moments. Claude reads CLAUDE.md files from the working directory and from the directories above it. A nested CLAUDE.md under the working directory, such as the one in `shaders/`, is discovered as Claude works with files there.

Size matters for that nested file. When a nested CLAUDE.md exceeds its per-file size limit, Claude receives only the start of it. If Tomás's shader notes are over the limit, the rules near the bottom never arrive.